**Automatic caching first, with five exceptions**

Automatic caching (a top-level `cache_control` field) is the default choice for multi-turn conversations on the Claude API. It gives the same result as marking the latest turn on every request, with no marker tracking in code. Explicit markers on content blocks are the right tool in five situations:

1. The prompt ends in content unique to each request.
2. Sections change at different rates.
3. Blocks need different TTLs.
4. One turn appends more than 20 positions.
5. The model or platform lacks automatic caching.